A retail data scientist wants an agent to review sales for 300 stores, querying the database for one store at a time and noting trends. The query results pile up, and the session fills its context window well before the last store.

This is a good match for SDK-based automatic context compaction, which compresses conversation history into a summary when token usage exceeds a configurable threshold. The November 24, 2025 Claude Cookbook tutorial lists two fitting cases: iterative data processing, where large datasets are handled in chunks or one entity at a time, and extended analysis sessions that span many entities. Database queries are also among the tools it works best with.

He enables it with `compaction_control` in the Anthropic Python SDK (0.74.1 or later), using a custom summary prompt so each store's findings are kept. Opus 4.6 users should prefer server-side compaction.